A warehouse team lets its agent adjust inventory through custom tools. The lead developer worries about a call that wipes a whole product line, and she also wants raw results tidied after each call. The Claude Agent SDK has a hook event on either side of a tool call; a hook is a function that the SDK runs on lifecycle events.

`PreToolUse` fires before a tool runs. It is commonly used to block dangerous operations or validate inputs, so the check against mass deletion goes there. `PostToolUse` fires after a tool returns, and its common uses are transforming results and triggering side effects, which covers the tidying.

In Python she registers both through `ClaudeAgentOptions`:

```python
options = ClaudeAgentOptions(
    hooks={
        "PreToolUse": [HookMatcher(matcher=None, hooks=[check_call])],
        "PostToolUse": [HookMatcher(matcher=None, hooks=[tidy_result])],
    },
)
```